Months ago, the Owner at a garden-planning app company accepted a risk on one item of the security review in claude.ai and typed an explanation. A QA engineer now wants to know why, and has been asking the Owner to copy such explanations into email.

The engineer can read them directly. The Security posture page calls these explanations "reasons": comments on an accepted risk for an automatic control or an information-only control. A member with **Can view** or **Can manage** sees them just as an Owner does, because role does not change which comments the page displays.

For reading alone, **Can view** is enough. It is a setting in the **Security posture** row, where present, of a custom role's **Admin permissions** tab, and it works only if the engineer's role type is **Custom**. It also shows every other comment that the page displays to an Owner.